Access Transparency, the Anthropic feature that logs an event when Anthropic personnel read an organization's retained Messages API or Claude Code content, has a stated delivery window and a stated scope. Its events arrive within 2 business days. Their scope is access by people, so automated processing falls outside what the events cover.